**Q: Where does the encryption key for an EFS Google Cloud bucket come from? Our key policies are strict about protection levels.**

The Terraform file makes it. For customer-owned storage in Enterprise Frontier Safeguards (EFS, in beta), the file that you download from the Claude Console creates a Cloud KMS key at the `HSM` protection level and encrypts the bucket with it. Two organization policies have to leave room for that:

| Policy | Must allow |
| --- | --- |
| `constraints/cloudkms.allowedProtectionLevels` | `HSM` |
| `constraints/gcp.restrictCmekCryptoKeyProjects` | The bucket's project |

If your protection-level policy currently leaves out `HSM`, change it before the apply. Policy changes can need up to 15 minutes to take effect.